# How to limit uploads to the built-in browser in Claude Desktop on 3P

These steps are for administrators of Claude Desktop on third-party (3P) who want to narrow what Claude uploads from a local Code session to pages in the app's built-in browser.

1. **Check whether uploads apply to your devices.** The capability exists in Claude Desktop 19.39161.0 or later, and it covers local Code sessions. Under Enterprise Admin Console management, your users might not have uploads available.

2. **Limit the files.** Set the configuration key `allowedWorkspaceFolders` to the folders you permit. From then on, Claude Desktop refuses any file that is neither in a listed folder nor in the session's own folder. The refusal holds no matter which permission mode the session uses.

3. **Limit the destinations.** Restrict which sites Claude can open in the built-in browser. With configuration keys, the site lists are `builtinBrowserAllowedDomains` and `builtinBrowserBlockedDomains`. In the Enterprise Admin Console, open **Organization settings** on claude.ai, go to the **Capabilities** page in the **Desktop 3P** section, and click **Manage site permissions** under **Browser site permissions**.

4. **Account for `localhost`.** Step 3 doesn't reach it, because the site lists place no limit on uploads to `localhost`. Approval questions don't cover it reliably either: in all permission modes, most uploads from the session's folders to a `localhost` page go through without the user approving them.

The two controls answer separate questions. `allowedWorkspaceFolders` determines which files Claude Desktop refuses, and the site lists determine which sites other than `localhost` can receive an upload.